Drafting a client proposal from the context of every call with that client, finding which pain points came up most in a month of user interviews, and getting a summary of the week's missed team meetings with items flagged for one's input are three jobs that rely on meeting records. All three appear as example prompts on the Claude marketplace listing for Grain, which captures and transcribes meetings for Claude to use. The proposal example names a sample client, AcmeCo.